**No secrets in state for Anthropic org resources, so is it harmless to share?**

*Only managing organization resources like workspaces and service accounts with the Anthropic Terraform provider.*

The first half is right: for organization resources, the state written when you use the Anthropic Terraform provider (in beta) contains no secrets. It is still revealing, because it shows which people and which service accounts can act in your organization. A reader would see your workspace and service account layout, federation issuers and rules, encryption key identifiers, and the endpoint URLs and header names of OpenTelemetry destinations. Members' names, emails, and roles appear too if you use the `anthropic_organization_user` or `anthropic_organization_users` data source. Decide who gets access with that contents list in mind.